A single attempt was not always enough in Anthropic's sessions with 45-minute pauses. A client that gave up after 30 seconds with no retry hit timeouts on Claude Fable 5.2, and sending only once on Claude Fable 5.1 left rate-limit refusals unrecovered. Six further Claude Fable 5.1 sessions repeated each refused call inside two seconds, and they supply that model's reported figure. The calls in question were prompt cache keep-alive requests, which resend an unchanged prefix with `max_tokens: 0` to refresh a 5-minute cache.